**Troubleshooting briefing: "agent terminated early: input_schema is invalid"**

*Applies to:* the documents MCP server (`servers/documents/`) that powers the contracts skill in the anthropics/healthcare plugin. The guidance comes from that skill's `verify` instructions.

*Symptom.* An agent fails at spawn with the message "agent terminated early: input_schema is invalid". The server itself reports no error, and a plain `tools/list` call shows nothing wrong.

*Cause.* The server's tool schemas must be JSON Schema draft 2020-12. The API validates them when an agent spawns, so that is the point at which a bad schema becomes visible. The `verify` skill names two zod idioms that emit draft-07 silently:

| zod idiom | What it emits | Replacement |
|---|---|---|
| `z.tuple([...])` | array-form `items` | `z.array().length(n)` |
| `z.union([...])` or `.nullish()` on primitives | `type: [...]` | `.optional()` or one type |

*Fix and confirm.* Replace the idiom, then run the tests. The file `servers/documents/test/schema.test.ts` guards against draft-07 output, and the skill says to run it after touching any tool's inputSchema:

```
bun test
```

*When agent tool lists change.* Editing which tools an agent may use calls for a different check, which is spawning a real agent:

```
claude --plugin-dir <plugin> -p "spawn subagent_type 'healthcare:documents-reader-cli' …" --allowedTools Agent
```

Here `<plugin>` stands for the plugin directory, and `healthcare:documents-reader-cli` is the reader subagent type that the `verify` skill uses in its example.